**My MCP server needs an LLM to summarize some text, but I don't want to ship an API key with it. Does the protocol have anything for that?**

It does, though the feature is being phased out. The Model Context Protocol (MCP) defines Sampling, a standardized way for a server to request a "completion" or "generation" from a language model through the connected client. The server needs no API keys of its own, and the client keeps control over model access, model selection and permissions.

Sampling is deprecated as of protocol version `2026-07-28`. New implementations SHOULD NOT adopt it, so for a server you are building now, the recommended route is to integrate directly with an LLM provider's API.